Paused jobs at a bicycle-repair manual service all go into one shared queue, and whichever worker is free picks up the next one. One worker calls Claude live on `/v1/messages`, and the other submits to the Message Batches API. Some continuations fail, seemingly at random.

The queue ignores a rule of Resumable Messages, the beta Claude API feature (header `resumption-2026-10-08`) that lets a request pause before Claude finishes its turn and continue with a token. A turn should be resumed on the endpoint where it paused. Moving it from a batch to `/v1/messages`, or from `/v1/messages` to a batch, might fail with `resumption_token_unusable`. Because the failure is possible and not certain, a few successful crossovers prove nothing.

The fix is to save the originating endpoint next to each token. Batch tokens then go into a new batch, and live tokens go back to `/v1/messages`.